One tool is all that appears in the tool list of the Claude marketplace plugin for comparing Dutch energy contracts in chat. That tool is called `compare-energy`, and the plugin it belongs to is Overstappen.nl, whose listing says it helps users find the cheapest energy supplier for their consumption or get personal switching advice.